**Starting work on a Claude reply while the rest is on its way**

A report generator written in Java may prefer to begin rendering early instead of sitting idle until Claude's whole message is available. The Anthropic Java SDK supports this by splitting the response into separate pieces, called chunks, that can be handled at the moment each one shows up. Every piece has the type `RawMessageStreamEvent`. To receive a message this way, pass your `MessageCreateParams` to `messages().createStreaming(params)`, shown here through the asynchronous client:

```java
client.async().messages().createStreaming(params).subscribe(chunk -> {
    IO.println(chunk);
});
```